**What granularities can Claude's Usage and Cost Analytics API break time into, and which time zone does it use?**

The optional `time_bucket_width` parameter of this beta API accepts three values: `1m` for minutes, `1h` for hours, and `1d` for days. Buckets are in UTC. Setting the parameter splits every combination of your grouped dimensions by bucket, and each row's `starting_at` and `ending_at` become the bounds of its bucket. A `1d` row might run from `2026-09-03T00:00:00Z` to `2026-09-04T00:00:00Z`.

Don't count on a row for every bucket. A bucket with no usage or cost produces no rows at all. A recent bucket might also be missing because its data hasn't arrived yet, so an absent row near the present doesn't prove that usage was zero.